SPIRE is the open-source reference implementation of SPIFFE, the CNCF standard for issuing identity to workloads. Several commercial products issue SPIFFE-conformant identities too. Anthropic's Workload Identity Federation (WIF) lets SPIFFE workloads authenticate to the Claude API without requiring SPIRE in particular. The condition is on the token: the implementation, open-source or commercial, must emit OIDC-compatible JWT-SVIDs, which are SPIFFE identities issued as signed JSON Web Tokens.